Customers of a greenhouse-monitoring service pick a Claude model from a dropdown, and the developer wants to enable the "run maintenance scripts" switch only for models that can request shell commands.

That capability is Claude Platform's bash tool, version `bash_20250124`, in which Claude names a command and the application executes it. Supported models include:

- Fable: `claude-fable-5-2`, `claude-fable-5-1`, `claude-fable-5`
- Mythos: `claude-mythos-5-2`, `claude-mythos-5-1`, `claude-mythos-5`, `claude-mythos-preview`
- Opus: `claude-opus-5-6`, `claude-opus-5-5`, `claude-opus-5`, `claude-opus-4-8`, `claude-opus-4-7`, `claude-opus-4-6`, `claude-opus-4-5-20251101`
- Sonnet: `claude-sonnet-5-6`, `claude-sonnet-5-5`, `claude-sonnet-5`, `claude-sonnet-4-6`
- Haiku: `claude-haiku-5-5`, `claude-haiku-4-5-20251001`

For any of these, the developer can turn the switch on and add `{"type": "bash_20250124", "name": "bash"}` to the request's `tools` list.